**A colleague told me the "fast execution" pattern for slash commands in the plugin-dev plugin means putting `model: sonnet` at the top of the file. Is that correct?**

Not quite: the value is `haiku`. In the command-development skill of Anthropic's plugin-dev plugin, the fast execution pattern for Claude Code slash commands looks like this:

```markdown
---
model: haiku
---

Quick simple task...
```

The `model` field sits in the YAML frontmatter, the block between the `---` lines, and the pattern is intended for simple, repetitive commands. The skill's `/quick-fix` example also sets `model: haiku`. The value `model: sonnet` does appear in the same set of examples, but on the `/research` and `/security-review` commands.